**A tool call stuck waiting for permission in the TypeScript Agent SDK**

Permission prompts have no timeout, so a tool call that never gets a `control_response` stays blocked indefinitely. This happens when a `canUseTool` callback resolves to `null` without the app having delivered the response itself. The TypeScript Agent SDK writes nothing to its transport for `null` (supported on Claude Code v2.1.199 or later), which suits only apps that already replied on their own channel with `requestId` echoed. Every other callback should have the SDK send the reply by returning a `PermissionResult`:

```typescript
return { behavior: "deny", message: "Not approved" };
```